# Inference Hooks in Claude Enterprise: How the Check Works

Inference hooks is a Claude Enterprise feature that places an organization's own policy in front of Claude. A compliance team uses it to inspect, and enforce rules on, three kinds of content before Claude receives them: every prompt, every tool call response, and the text of uploaded files. The feature is generally available to Enterprise plans, and its reach includes Claude, Claude Code, Cowork, and all the other Claude Enterprise products.

## The sequence for one prompt

The policy runs on a server that the organization hosts. Once inference hooks are on, each prompt follows the same order of events:

1. A user submits a prompt.
2. Before generating any response, Claude sends the prompt to the organization's server.
3. The server compares the prompt with the organization's policy.
4. The server answers allow or deny.
5. Claude, which has been waiting for that answer, continues only after it arrives.

The verdict therefore comes ahead of generation. One exception matters: when the server is unreachable, returns an error, or is too slow to answer, the "Failure handling" setting governs the outcome, and its default lets the request proceed with no check.

## Where the check takes place

The check happens inside Claude's infrastructure, not on the computer or phone of the person who typed the prompt. Inference hooks consequently do not depend on anything being installed on employees' devices. The organization supplies the server and the policy, and Claude calls that server from its own side.